After hearing that Claude can display a running iPhone app next to the chat, Ben spends ten minutes combing through settings and trying slash commands to turn it on. He finds nothing and assumes that his setup is broken.

There is nothing to switch on. The iOS Simulator pane in Claude Code Desktop, in public beta on macOS, needs no command and no setting. It opens by itself whenever Claude builds, installs, launches, or checks the app in a simulator, and it then streams the device screen live. Provided that Ben's Mac meets the requirements (Claude Desktop v1.24012.0 or later, macOS 15 or later, and Xcode with the iOS platform installed), he only has to ask Claude to run his app in the simulator, and the pane appears beside the conversation.